To verify an Access Transparency event against the transparency log (beta, available through Anthropic's Compliance API), a verifier reconstructs the event's leaf, meaning its entry in the log's Merkle tree, and accepts the event if the inclusion proof matches. The JSON in that leaf is written in a canonical form set by a published standard. That standard is the JSON Canonicalization Scheme, known by number as RFC 8785 and published at https://www.rfc-editor.org/rfc/rfc8785.